A review of the current routing process comes first when building a support ticket workflow with Claude, ahead of any automation. Useful questions for the review:

- Which criteria determine the SLA (service level agreement) or service offering that applies?
- Does routing decide which support tier or product specialist receives a ticket?
- What automated rules or workflows already exist, and when do they fail?
- What happens to edge cases or ambiguous tickets?
- How does the team set priorities among tickets?

Knowing more about how humans handle cases makes it easier to work with Claude on the task.